**The `weather` server entry in `claude_desktop_config.json`**

The `weather` entry under `mcpServers` in `claude_desktop_config.json` tells Claude for Desktop two things: that a Model Context Protocol (MCP) server named "weather" exists, and that it is launched by running `node` with the path of the built server file. The `command` field names the executable and `args` lists its arguments. On macOS or Linux the entry looks like this, with the placeholder replaced by the real absolute path:

```json
{
  "mcpServers": {
    "weather": {
      "command": "node",
      "args": ["/ABSOLUTE/PATH/TO/PARENT/FOLDER/weather/build/index.js"]
    }
  }
}
```